A developer who wants an Android app to present video sessions through a fully custom interface, rather than through the Zoom Meeting UI, is working in the territory of Zoom's Video SDK. Guidance for that job ships inside a Claude plugin for Zoom integrations. The plugin sits in the `partner-built/zoom-plugin` directory of Anthropic's knowledge-work-plugins GitHub repository, and the relevant piece is its Android Video SDK platform skill, found under `skills/video-sdk/android`.